**Guidance and materials that Claude Code works from: three updates of September 2026**

Work in Claude Code draws on skills, on instruction files and on the results that tools return. Versions 2.1.282 and 2.1.283 touched each of these.

The `claude-api` skill was updated in version 2.1.282 (September 24, 2026). On refusals, it distinguished two moments. A mid-stream refusal, one that comes after output has begun, bills at normal rates. A pre-output refusal, one that comes before any output, counts against rate limits, and for its billing the skill linked to the "How refusals are billed" docs. The skill also began recommending `ant apply` as the way to keep Managed Agents resources as version-controlled files.

Instruction files received attention in version 2.1.283 (September 25, 2026). That release added `/doctor prompt-audit`, which examines CLAUDE.md files, skills, agents and commands for prompting patterns written for older models. It also improved how `prompt-audit` treated Claude Code configuration. Three kinds of finding moved to the top of the report: stale paths, stale commands, and instruction files that contradict one another. Thinking keywords documented by Claude Code were kept by the audit.

Tool results changed in the same 2.1.283 release. MCP servers provide tools to Claude Code, and some of those tools return images. After the improvement, each such image was additionally written to a file. Consider an MCP tool that returns a screenshot: with the saved file available, Bash could run a command on it and Read could open it, and other tools had the same access.